**Knowing the outcome but not the route in Claude Code**

Some tasks have a clear finish line and an unclear path. You might know that every test in `src/billing` must pass without knowing which changes will get there. Whenever the end state is easier to state than the sequence of steps, set a goal in Claude Code with `/goal`. Claude then continues over multiple turns until an evaluator, working only from the transcript, confirms that the stated outcome has been reached.